**Q: Network-level restriction for Claude in Foundry. Possible? Where's it set?**

It's possible, and it's set on the resource. In Claude in Microsoft Foundry, the Foundry resource is the outer container that holds your security and billing configuration, while deployments are the model instances that live inside it. To restrict network access, you add that Foundry resource to a private network, meaning an Azure Virtual Network. Microsoft's private link instructions for Foundry cover the setup steps. Requests still authenticate with either an API key or a Microsoft Entra ID token, the two methods that Claude in Microsoft Foundry supports.